Kofi maintains a script that prepares project settings for new hires. He wants Claude Code to explain its coding choices from day one, and he's about to write `explanatory` in lowercase because that spelling worked when he typed it as a command.

The setting is Claude Code's output style, the instructions that shape role, tone, and format for every response in a session. It can be set without any menu by editing the `outputStyle` field in a settings file:

```json
{
  "outputStyle": "Explanatory"
}
```

Capitalization is handled differently in the two places. The `/output-style` command ignores case, which is why his lowercase version worked there. The `outputStyle` field should match the letter case of the style's name: `Proactive`, `Concise`, `Explanatory`, or `Learning`. Kofi's script needs the capital E.